A game studio is opening a second office, and its operations lead, Rafael, has a new Claude for Enterprise organization created under the studio's existing account. The original organization already has the arrangement in which Anthropic does not store Claude Code prompts and replies, so Rafael figures the new office inherits it.

It does not carry over. That arrangement is Zero Data Retention (ZDR) for Claude Code, under which prompts and responses are not stored after the response returns, except where needed to comply with law or combat misuse. ZDR is enabled one organization at a time. Sharing an account with a ZDR organization gives a newly created organization no automatic coverage.

Rafael needs to contact the studio's Anthropic account team and ask them to enable ZDR for the new organization separately. The same request is necessary for every organization that the studio adds later.